**Reading a memory from Terraform**

A memory store holds text documents called memories, each located at its own path. To read one of those documents in a Terraform configuration, use the Anthropic Terraform provider, whose official source address is `anthropics/anthropic` and which is currently a public beta release. The data source that performs the read is named `anthropic_beta_memory`.

```hcl
source = "anthropics/anthropic"
```